**A cause of lost cache prefixes between requests**

When cached prefixes from earlier turns stop being reused in a Claude Messages API conversation, one thing to check is whether the effort level changed at the request level. A Python SDK call that passed `output_config={"effort": "medium"}` followed by one passing `output_config={"effort": "high"}` can have this effect. The reason is that this request-wide setting influences how the prompt is rendered. The setting in question is the top-level `output_config.effort`.